**Q: The WisdomAI plugin for Claude only has list and get tools for domains, right? Nothing named create or delete?**

That is mistaken. The WisdomAI plugin's Claude marketplace listing includes two draft tools and four domain deletion tools.

Draft tools:

```
create_domain_draft
get_domain_draft
```

Deletion tools:

```
delete_domain_knowledge
delete_domain_metric
delete_domain_relationship
delete_domain_synonym_set
```

By their names, the four deletion tools correspond to domain knowledge, domain metrics, domain relationships and domain synonym sets. The draft pair consists of one `create_` tool and one `get_` tool. These six appear in the WisdomAI tool list alongside the list and get tools, such as `list_domain_metrics` and `get_domain_metric`.